**How do I install the NPI Registry integration in Claude Code?**

Add the healthcare plugin marketplace first, then install the plugin from it. Run these two commands in Claude Code, in this order:

```
/plugin marketplace add anthropics/healthcare
/plugin install npi-registry@healthcare
```

Restart Claude Code after the install. Then verify that the server is connected by running:

```
/mcp
```

The integration gives Claude access to the CMS National Plan and Provider Enumeration System (NPPES), where it can validate, look up and search US healthcare providers by National Provider Identifier (NPI).